Before marking anything for caching in a Claude API request, sort its inputs by stability: which parts are the same across requests, such as a static system prompt, and which change. Prompt caching matches on a prefix, so changing content placed ahead of a breakpoint defeats it, a known anti-pattern. With the inputs sorted, an established breakpoint pattern decides the positions. The result is a deliberate, not improvised, placement of `cache_control` markers.